Before an earnings update goes to the user, eight areas get a last quick look: Page 1, Numbers, Citations, Estimates, Charts, Length, Hyperlinks and Timeliness. The report counts as ready for delivery once every one of them checks out. This closing pass is called the "5-Minute Final Review", and it appears under "Pre-Delivery Final Check" in the best-practices reference of the earnings-analysis skill, part of the earnings-reviewer plugin in the anthropics/financial-services repository from Anthropic.